Reusing context across workflows instead of reprocessing it is what prompt cache efficiency signifies in one Claude customer's results. That customer's figure in production was 90%+, listed among the outcomes it achieved with Claude. The number comes from the case study on CircleCI, the software company behind the Chunk agent.